**Why a Zoom Team Chat integration can fail after deployment**

The Zoom plugin is a partner-built Claude plugin for planning, building and debugging Zoom integrations, kept in Anthropic's `knowledge-work-plugins` repository on GitHub. Its team-chat skill includes a troubleshooting guide on deployment issues, and that guide starts from a specific symptom: an integration that runs correctly on a developer's machine and then breaks in production.

Four causes are named for this symptom. The first is misconfigured DNS or HTTPS. The second is that the environment blocks outbound calls. The third is that environment variables or secrets are missing. The fourth is that the application loads the wrong env file at runtime, an env file being a file such as `.env` that holds environment variable settings.

The last two causes are related but distinct. In one, a needed value is absent. In the other, a file is loaded, but it is not the intended one. The guide ties the wrong-file problem to split setups, where configuration is divided across more than one env file, and it gives this pair as its example:

```
team-chat-api/.env
chatbot-api/.env
```

With two files in play, a developer troubleshooting production has to establish which of them the running process actually read.

A separate heading in the same guide covers webhooks that time out. A webhook is an HTTP request sent to an application's endpoint to notify it of an event. The guide's advice for timeouts is a single line: "Respond fast and move long-running work to async jobs." The handler should therefore reply quickly, and any slow processing should run asynchronously, outside the request that is waiting for a reply.